Setting the `tool_choice` type to `tool` or to `any` forces tool use in the Claude API, meaning Claude calls a tool even when it could answer directly. With `tool`, the developer names the tool. With `any`, Claude makes the selection. Both depend on a model that accepts forced tool use, such as Claude Opus 5, and both return an error with manual extended thinking (`thinking: {type: "enabled"}`). Claude Fable 5.2 and 5.1, Mythos 5.2 and 5.1, Opus 5.6 and 5.5, and Sonnet 5.6 and 5.5 reject them with a 400 error.